**Checklist: handing Claude conversations to a different account or cloud**

Use these steps when stored conversations contain thinking blocks and the traffic is moving. They concern preserved thinking, the feature that determines which returned thinking blocks Claude can use.

1. **Confirm the destination.** Preserved thinking is stable on the Claude API, Amazon Bedrock (bedrock-runtime included), Claude Platform on AWS, Microsoft Foundry, and Claude Models on Google Cloud in both its Anthropic managed and Google managed forms.
2. **Leave the histories whole.** A move between accounts or cloud platforms behaves like a model switch, so continue sending the full history.
3. **Find out which models wrote the thinking.** Six models produce blocks that work only in the originating account or a linked one: Claude Fable 5.2, Claude Mythos 5.2, Claude Opus 5.6, Claude Sonnet 5.6, Claude Sonnet 5.5 and Claude Haiku 5.5. When another account sends them, the API drops them and doesn't bill them, and the drop doesn't fail the request.
4. **Establish what "account" means there.** The definition depends on the platform, so settle it for the destination before assuming the blocks will carry over.
5. **Allow for account standing.** Blocks that come from an account that isn't in good standing can also be dropped by the API.
6. **Treat agent tooling separately.** Claude Code and the Claude Agent SDK can return a 403 error for a conversation from another organization, so keeping the full history doesn't guarantee success there.
7. **Inspect the first responses.** Read `input_transformations`, the response field that lists which thinking blocks the API dropped or let through. It shows whether the earlier reasoning survived the move.